`except anthropic.BadRequestError as error` belongs around a Python client's answers to `agent.custom_tool_use`, the Claude Managed Agents (beta) event for a custom tool call. The server can refuse a result that comes late. Catching the exception lets the client log `error.message` and go on to the next event on the stream. Here `call_tool` is your own function, and the snippet handles calls whose permission is `allow`.

```python
for event in stream:
    if event.type == "agent.custom_tool_use" and event.evaluated_permission == "allow":
        try:
            result = call_tool(event.name, event.input)
            client.beta.sessions.events.send(
                session_id,
                events=[
                    {
                        "type": "user.custom_tool_result",
                        "custom_tool_use_id": event.id,
                        "content": [{"type": "text", "text": result}],
                    },
                ],
            )
        except anthropic.BadRequestError as error:
            print(f"  Answer to {event.name} refused: {error.message}")
```